**I'm new to Claude Code. When it's editing a bunch of files, is there a way to see the edits pile up as it goes, without leaving the chat?**

There is when you use fullscreen rendering, the research-preview display mode of the Claude Code CLI. Run `/diff` and a diff panel opens beside the conversation. With the chat and the panel side by side, you can follow the changes as they accumulate while Claude is still working.

If you aren't sure which renderer you're in, `/tui` with no argument prints the active one, and `/tui fullscreen` relaunches Claude Code into fullscreen rendering.